While extending a market-research product so that one assistant can involve others, a developer copies settings from an agent the team created earlier and finds a `coordinator` type there. That is the older type, which an existing agent in Claude Managed Agents (beta, header `managed-agents-2026-04-01`) can still have. The `multiagent` field of the CreateAgent request body now has the shape `{type: "multiagent_20261001", workflows?, subagents?, advisor?}`.

The three members, `workflows`, `subagents` and `advisor`, are all optional, as the question marks show. Each one is an object, either `{"type": "enabled"}` or `{"type": "disabled"}`. For the new research agent, the developer writes:

```json
"multiagent": {
  "type": "multiagent_20261001",
  "subagents": { "type": "enabled" },
  "workflows": { "type": "enabled" },
  "advisor": { "type": "disabled" }
}
```

Code that reads back the team's agents should be ready to meet either `multiagent_20261001` or `coordinator`.